"Publish to org" is the button in Claude that publishes a user's skill to their Team or Enterprise organization. A skill gives Claude specialized knowledge and workflows. The button can be missing for two reasons: the organization's Publishing setting may be turned off, or the skill may not be one that the user created. If the skill is the user's own and the button still isn't visible, the user should check with the organization owner.